`ZoomVideoSDKShareStatus_Start` and `ZoomVideoSDKShareStatus_Resume` are the two share statuses on which a Zoom Video SDK app for Windows subscribes to a share. The Zoom plugin in Anthropic's knowledge-work-plugins repository shows two options through `pShareAction`, the share action passed to `onUserShareStatusChanged`. With the Canvas API the SDK renders the share; with the Raw Data Pipe the app renders it.

```cpp
// Canvas API (SDK-rendered)
pShareAction->getShareCanvas()->subscribeWithView(shareHwnd, ZoomVideoSDKVideoAspect_Original);

// OR Raw Data Pipe (self-rendered)
pShareAction->getSharePipe()->subscribe(ZoomVideoSDKResolution_720P, myDelegate);
```